**Q: I'd like Claude Code to go through our open PRs every morning without me kicking it off. What are my options?**

Claude Code has four ways to run a recurring task like that, whether it's a morning PR review, a weekly dependency audit, or an overnight check for CI failures. Choose by where the work should happen:

- **Cloud scheduled tasks** run in the cloud, on Anthropic-managed infrastructure by default.
- **Desktop scheduled tasks** run on your own machine through the desktop app.
- **GitHub Actions** runs Claude in your CI pipeline.
- **`/loop`** runs inside the CLI session you currently have open.

If the review has to happen while your computer is off, a cloud scheduled task fits. If it needs local files or uncommitted changes, use a desktop task.